**Questions and answers: Anthropic-side settings for Entra Workload Identity on AKS**

These answers cover Workload Identity Federation, in which an Azure Kubernetes Service (AKS) pod exchanges a Microsoft Entra token for an Anthropic access token to call the Claude API.

**Which Token issuer option should I pick in the Connect workload wizard?**
That depends on the version of your Entra tokens. The Claude Console wizard preselects v1, which suits tenants whose existing app registrations emit v1.0 tokens. Anyone with v2.0 tokens should switch to **v2.0 (login.microsoftonline.com)**.

**What does a complete federation rule look like?**
A federation rule matches token claims and targets an Anthropic service account. For v2.0 tokens:

```json
{
  "name": "azure-inference-worker",
  "issuer_id": "fdis_...",
  "match": {
    "audience": "<APP_ID>",
    "claims": {
      "oid": "9f8e7d6c-1a2b-3c4d-5e6f-...",
      "tid": "<TENANT_ID>"
    }
  },
  "target": {
    "type": "service_account",
    "service_account_id": "svac_..."
  },
  "workspace_id": "wrkspc_...",
  "oauth_scope": "workspace:developer",
  "token_lifetime_seconds": 600
}
```

Here `<APP_ID>` is the client ID of the app registration that stands for the Claude API audience, and it must equal the token's `aud`. The `oid` value is the managed identity's object ID, and `tid` is your tenant ID.

**Why match on `oid`?**
A tight `oid` match narrows the set of identities whose tokens can be exchanged under the rule.

**What do I do if an Entra token leaks?**
Disable the federation rule. How long a leaked token remains exchangeable grows with the issuer's `max_jwt_lifetime_seconds`, the longest token lifetime that the issuer record accepts.

**My tenant also runs managed identity workloads. Does the issuer change?**
Yes. Set `max_jwt_lifetime_seconds` to `86400`, one value that covers the managed identity workloads and the AKS pods alike.